Every morning an operations lead starts the same agent and types the same opening request: list yesterday's failed jobs. The developer who maintains the tool wants that request to be sent automatically whenever the agent starts as the main agent.

The TypeScript Agent SDK offers this through `initialPrompt`, an optional string field of `AgentDefinition`, the type that configures an agent programmatically. Its text is auto-submitted as the first user turn when the agent runs as the main thread agent.

```typescript
const morningCheck: AgentDefinition = {
  description: "Use for the daily job review",
  prompt: "You review scheduled jobs and summarize failures.",
  initialPrompt: "List yesterday's failed jobs."
};
```

The two prompt fields have different roles. `prompt` is required and serves as the agent's system prompt, while `initialPrompt` is submitted as a user turn. The automatic submission is tied to running as the main thread agent.